Hannah is the solo founder of a recipe app. Anthropic flagged some of her app's messages for her to review, she read them, and she found nothing wrong. She has no tooling for this and wants the shortest command that records her answer.

One curl call to Respond to Review Case, a beta endpoint of the Claude API, does it. `$CASE_ID` holds the compliance review case's `rvc_...` ID, and `$ANTHROPIC_API_KEY` holds an Admin API key with the `write:compliance_review_cases` scope:

```bash
curl https://api.anthropic.com/v1/compliance/review/cases/$CASE_ID/respond \
    -H 'Content-Type: application/json' \
    -H 'anthropic-version: 2026-10-21' \
    -H "Authorization: Bearer $ANTHROPIC_API_KEY" \
    -d '{
          "determination": "no_violation"
        }'
```

The `anthropic-version` header shown here is optional for this endpoint, and so is `anthropic-beta`. With `no_violation`, Hannah sends no `policy_categories`. The call closes the case, and she can't reopen it afterwards.